Client-side tools on the Claude API are tools whose calls run in the developer's own application, such as a user-defined function or the `bash` tool. A request that uses them is priced the same as any other Claude API request, by input and output tokens. Server-side tools, which run on Anthropic's infrastructure, differ: they can incur additional charges that depend on their specific usage.